**I've deployed plenty of Office add-ins. Our Entra app for the Claude Office add-in is definitely registered in the correct cloud, so I assume `Tag: 9n156` on Outlook for Mac can't come from anything in our tenant's configuration. Right?**

Not quite, because your tenant's Conditional Access policies can still be responsible. The error means Outlook's auth broker can't complete, and the usual cause is a sovereign-cloud account hitting an app registered in the commercial cloud. When the app is already in the right cloud, the claude-for-msft-365-install plugin's Entra app guide says to check Conditional Access next. The deprecated *Require approved client app* grant blocks nested app authentication (NAA), the broker-based sign-in that desktop Office uses for the add-in. Look for that grant in your policies.